Find Next and Find Previous were keyboard shortcuts added to in-app search in Claude Desktop v1.12603.1, released on 2026-06-11, as a general change to the app. The same version brought model-picker memory to Code: the model picker began to remember the last model the user had chosen.